An event organizer selling sponsorships for a manufacturing conference knows exactly whom he wants to reach: marketing directors at industrial suppliers. He has no names yet, and since sponsors are usually won by phone in his experience, email addresses alone will not do.

In the Lusha plugin for Claude, the `prospect` component starts from a description like his. Lusha's listing in the Claude marketplace says it builds a targeted list of contacts or companies from Lusha and returns verified phone numbers alongside emails. It is meant for requests shaped like "find me [title] at [company type]". Filling in the brackets, the organizer would write "find me marketing directors at industrial suppliers" in a Claude chat with Lusha connected. The same component can build a list of companies instead of individual people.